A volunteer maintainer named Tomasz looks after an events plugin for a community choir's WordPress site. He tags releases by hand and would like to be able to turn deployment off when he needs to. He asks what a Claude marketplace plugin could give his repository.

The listing for WP Repo Standard names five things: automatic versioned releases, a deploy switch, linked issues, a protected main branch and WordPress skills for Claude. Two of them match his complaints directly. Automatic versioned releases address the manual tagging, and the deploy switch is described as a deploy workflow with an on/off switch.

Because his repo already exists, the route is the adopt command, which brings an existing WordPress plugin or theme repo up to the wordpress-plugin-boilerplate standard:

```
/wp-repo-standard:adopt
```

The five items are the listing's own description of what the plugin provides.